Supplier catalogs arrive from hundreds of unknown senders, and a furniture retailer's agent reads them all to update prices. An engineer wonders what would happen if one catalog hid instructions telling the agent to post its findings to a stranger's server. The agent runs on Claude Managed Agents (beta), in per-session Kubernetes pods created by the `cma-sandboxes` Helm chart with default network settings.

Those defaults would not stop the post. The chart's network policies leave the public IPv4 internet open to a sandbox. What they block is private address ranges, the cloud metadata server, and whatever is listed in `egress.clusterCIDRs`:

```yaml
egress:
  clusterCIDRs:
    - 203.0.113.10/32     # your cluster's Kubernetes API endpoint
```

A prompt-injected agent, meaning one steered by instructions planted in the content it reads, can send what it reads to any address within its sandbox's reach. By default, that includes public servers outside the blocked addresses.